Putting the token directory on tmpfs keeps an Idira Secure Workload Access (SWA) identity token for the Claude API off disk, but the directory is gone after each reboot. On a VM or bare-metal host, the system service that runs `spiffe-helper -config helper.conf`, under the same user as the workload, should therefore create its `cert_dir` whenever it starts. These two systemd settings handle that:

```text
RuntimeDirectory=swa-agent/anthropic
RuntimeDirectoryMode=0700
```